A `claude_proj_` ID from a report in Claude Platform's Usage and Cost Analytics API (beta header `analytics-usage-cost-2026-08-24`) may have no name because its project had no chat activity during the dates used for the lookup. The remedy is a longer range, reaching back as far as January 1, 2026, which can help when chat activity happened outside the first one. The dates to adjust are `starting_date` and `ending_date` (`startingDate` and `endingDate` in Java and PHP, `StartingDate` and `EndingDate` in C# and Go) on Get Chat Project Usage.